**In review** is the status of a Sign in with Claude OAuth app (beta) after you submit it, unless Anthropic approves it at once. Test users can still sign in during this time. The review ends in one of two results, which Anthropic usually emails to the person who published the app. **Active** means that any Claude user can sign in. **Not approved** means that only test users can, and you contact Anthropic support to ask for another review.